An administrator who configures Claude for M365 to use Vertex AI should leave the OAuth client secret out of the manifest URL's query string. Anything credential-like placed there is sent to Anthropic's server at `pivot.claude.ai` whenever the Office add-in loads, and request logs record it. Those logs can also capture a second value, which the Vertex AI sign-in sends back in a query string and which cannot be turned into a token without that secret. The value is Google's one-time authorization code.